# Troubleshooting: a Claude Tag session is not authenticated to a service

**Symptom.** A credential was added to a Claude Tag Bundle with the beta Create Bundle Credential endpoint of the Claude API, yet a session that uses the Bundle fails to authenticate to the outside service.

**Check the host.** Claude Tag sends the credential to the hosts in `allowed_hosts`. A wildcard entry such as `*.example.com` matches `api.example.com` but not `example.com`, so the bare domain needs a separate entry.

**Check the path.** When `path_prefixes` has entries, the credential goes to paths that start with one of them. With `["/v2"]`, a request to `/v1/items` falls outside the credential. An empty list allows every path, as does null in the create request.

**Check the kind of request.** The HTTP method is not the cause, because any method is covered on the credential's hosts and paths. In an Anthropic-hosted environment, however, the credential mechanism does not apply to Claude's fetch tool, to GitHub API requests, or to Git operations on GitHub.

**Check the secret itself.** The create call never tries the secret against the service, so a mistyped token is not caught there. Responses give no way to inspect it either, because secret values are never returned. Compare against your own copy of what was submitted.

**Read `last_used_at` with care.** This field of the credential object holds the time the credential was last sent and is null when it never was. It can trail the last use, so an old timestamp does not prove that recent requests went without the credential.